Six hundred maintenance reports pile up each quarter at a wind-farm operator, and an engineer has been writing her own orchestration script to split them among agents, wait for each batch, and merge the findings. Claude Managed Agents can take over that coordination. On October 9, 2026, it gained dynamic workflows, in beta with the `managed-agents-2026-04-01` beta header.

For work with many pieces, such as reviewing hundreds of documents, the agent itself can write a workflow. A workflow is a program that runs many agents in phases and combines their results. The server executes it in the background, and each execution is called a workflow run. For the operator, one phase might read the reports and a later one might merge recurring faults into a single list. The engineer enables the feature through the agent's `multiagent` field and sends the beta header.